**Q: What happens if I ask Merch Maker for an item that it doesn't carry? I'd hate to fall for a mock-up of something that can't be produced.**

According to its listing on the Claude marketplace, the Merch Maker plugin only offers products and designs that it can actually make. When you request something that it does not sell, you get two things back: a plain answer, and the closest products that it does sell. The listing also describes the design options as being prepared on real products, each with a price. By that account, what the plugin shows you in the chat is limited to merch that it is able to produce.